The Admin role in a Claude Console organization is one of two roles needed to find a connector in the Console and request its review for sign-up from your connector (signing in with Claude beta). The same Claude account must also hold a role that manages the listing in the claude.ai organization that owns it. For Team and Enterprise plans, use an Owner or Primary owner. The claude.ai Admin role has no ability to manage listings, and a custom role might not work.